`/heapdump` is a Claude Code command that writes `.heapsnapshot` files. A heap snapshot can contain the full conversation and any credentials that the process held. Claude Code's cleanup mechanisms skip these files: the retention sweep, which removes old data, does not touch them, and neither does `claude purge`, which deletes a project's stored state. If anyone ran `/heapdump` on the machine, delete the snapshots yourself.